**Q: To cut latency on my MCP server, could I start handling the request and check the access token in parallel?**

No, validation has to come first. According to the Model Context Protocol (MCP) authorization specification (2026-07-28), MCP servers MUST validate access tokens before processing the request, and that validation has to confirm the token was issued specifically for that MCP server. Starting the work while the check is still pending puts the two steps in the wrong order. The same requirement has a second half: the server must take all necessary steps to make sure no data goes back to unauthorized parties. A server that accepts tokens issued for other resources lets an attacker gain unauthorized access or otherwise compromise it.